**Q: How can I find out which Microsoft permissions are still missing for Claude Desktop's local Microsoft 365 connector, and what breaks without them?**

Use **Test permissions** in the in-app configuration window, available in Claude Desktop 20.3155.0 or later. Select it and sign in to Microsoft. The test lists each permission that isn't approved yet, together with the tools that can't work without it.

In Claude Desktop 20.10192.0 or later, the test also works on a device that gets the connector's entry from the Enterprise Admin Console or from your device management. **Test this connection** is a different check for the local Microsoft 365 connector in Claude Desktop on 3P: it verifies that the server starts and lists its tools.